One shared constant in a genealogy research helper holds the reasoning settings for every Claude API call, whichever model the user's plan selects. Since a newer model joined the list, that single value no longer suits them all.

The `thinking` parameter, which controls Claude's reasoning before it answers, takes a different object for each group of models. Fable and Mythos 5/5.1/5.2, Opus 4.6 and later, and Sonnet 4.6 and later use adaptive thinking. Older models use enabled thinking with a token budget. The helper should therefore choose the object per model:

```typescript
const thinking = isOlderModel
  ? { type: "enabled", budget_tokens: N } // older models
  : { type: "adaptive" };
```

Here `isOlderModel` and `N` are the app's own values. The branch matters most for Claude Opus 5.6, Claude Sonnet 5.6 and Claude Opus 5.5, where `budget_tokens` returns a 400.